The Video SDK Web runbook in the Zoom plugin, a partner-built Claude plugin in Anthropic's knowledge-work-plugins repository, states its own status near the top. It calls itself "an operational convention (recommended), not a required skill file", and it names `SKILL.md` as the skill's entrypoint. The runbook also carries a warning about versions: SDK and API names can drift from one version to another, so a developer should validate the current names against the docs or raw docs before release.